**Halfway through paging a big local session in the Compliance API, I hit `transcript_read_server_busy`. Should I skip that page or restart from the beginning?**

Do neither. When `GET /v1/compliance/apps/sessions/local/{session_id}/messages` returns a 429 with that value in `error.details.error_code`, wait the number of seconds in the `retry-after` header and send the identical request again. Keep the same `page` value, or leave `page` off if the original request had none.

Should the retry fail the same way, wait and resend once more, as often as needed. Without a `retry-after` header, use exponential backoff: start at 1 second and double up to 60 seconds. If the error keeps recurring across runs, contact your Anthropic representative and include the `request-id` response header.